Standing consent is the permission that lets a model start multiagent workflows without asking first. In an orchestration mode on the Claude API, a session-level switch for default fan-out to parallel subagents, it is granted in the orchestration tool's description. That description says that while the mode is on, the model should author and run a workflow for every substantive task. In Anthropic's example the tool is named Workflow.